One or two sentences for the problem, one or two for why it matters, two to four bullets for learning objectives: these are the sizes set for the pieces of a Claude Cookbooks introduction. The bullets describe what readers will be able to do, and an author may add a single sentence about broader applications, though that last piece is optional. The numbers come from the introduction structure in the cookbook-audit skill's style guide in the anthropics/claude-cookbooks repository.